A junior programmer at a shipping company is asked to change one discount rule. She finds the same calculation pasted into four files, each containing an unexplained `0.85`. The change takes two days, and she misses one copy. She wants to know what to call this problem when she raises it with her lead.

In the `tech-debt` skill of Anthropic's Engineering plugin, published in the GitHub repository anthropics/knowledge-work-plugins, this is code debt. The skill gives three examples of it: duplicated logic, poor abstractions and magic numbers, which are literal values with no stated meaning. The risk that it attaches to code debt is bugs and slow development.

Her case shows both. The pasted calculation is duplicated logic and `0.85` is a magic number; the missed copy is the bug, and the two lost days are the slow development.